Converting percentages back into solved-problem counts gave the developer of a genealogy app figures that would not line up. She was comparing Claude models for a coding agent with Anthropic's SWE-bench Pro results and had assumed a single problem set. Anthropic's measurements on this software-engineering benchmark use three.

- **482:** the subset selected for compatibility with Anthropic's evaluation harness.
- **478:** what remains when grading containers reach only internal package mirrors. One problem needing a live website is dropped, and the reference solution fails on three more. Claude Opus 5.5 and Claude Sonnet 5.5 comparisons use this set.
- **463:** the set for Claude Fable 5.2 comparisons, after removing 15 more problems whose reference solution fails without network access.

She should write the problem count next to each score and compare figures that share one. Opus 5.5 appears over both 478 and 463, from the same runs.